# Setup checklist: preparing an EKS cluster for Claude API federation

Workload Identity Federation lets a pod on Amazon EKS authenticate to the Claude API with a service-account token that Kubernetes projects as a file. This checklist covers the cluster side.

**Confirm access.** You need `kubectl` access, and the cluster must have an IAM OIDC provider enabled.

**Record the issuer.** No two EKS clusters share an OIDC issuer. Print yours:

```bash
aws eks describe-cluster \
  --name <cluster-name> \
  --query "cluster.identity.oidc.issuer" \
  --output text
```

Expect something like `https://oidc.eks.us-west-2.amazonaws.com/id/6FA42E7BFDE8549CB...`. This URL is what you register with Anthropic as the federation issuer.

**Project and mount the token.** Name the service account in the Pod spec, add a `projected` volume whose `serviceAccountToken` source targets the Anthropic audience, and mount it read-only.

```yaml
apiVersion: v1
kind: Pod
metadata:
  name: inference-worker
  namespace: inference
spec:
  serviceAccountName: inference-worker
  volumes:
    - name: anthropic-token
      projected:
        sources:
          - serviceAccountToken:
              audience: https://api.anthropic.com
              expirationSeconds: 600
              path: token
  containers:
    - name: app
      image: your-registry/inference-worker:latest
      env:
        - name: ANTHROPIC_IDENTITY_TOKEN_FILE
          value: /var/run/secrets/anthropic.com/token
        - name: ANTHROPIC_FEDERATION_RULE_ID
          value: fdrl_...
        - name: ANTHROPIC_ORGANIZATION_ID
          value: 00000000-0000-0000-0000-000000000000
        - name: ANTHROPIC_SERVICE_ACCOUNT_ID
          value: svac_...
        - name: ANTHROPIC_WORKSPACE_ID
          value: wrkspc_...
      volumeMounts:
        - name: anthropic-token
          mountPath: /var/run/secrets/anthropic.com
          readOnly: true
```

**Check the file path.** The mount point `/var/run/secrets/anthropic.com` joined with `path: token` gives `/var/run/secrets/anthropic.com/token`, which is the value of `ANTHROPIC_IDENTITY_TOKEN_FILE`.

**Fill in the identifiers.** The other four variables carry the federation rule, organization, Anthropic service account and workspace. `ANTHROPIC_WORKSPACE_ID` becomes mandatory when the rule spans more than one workspace.